**Design note: one review-case sync job for several platforms**

*Goal.* Keep a local copy of review cases, Anthropic's records of flagged messages, from the beta List Review Cases endpoint, with a job that can run against the Claude API, Claude Platform on AWS, or Google Cloud (Anthropic managed).

*URL construction.* All three URLs end in `/v1/compliance/review/cases`, so the job treats the prefix as configuration:

```text
https://api.anthropic.com/v1/compliance/review/cases
https://aws-external-anthropic.$AWS_REGION.api.aws/v1/compliance/review/cases
https://claude.googleapis.com/v1/projects/$ANTHROPIC_GOOGLE_CLOUD_PROJECT/locations/global/claudeOrganization/invoke/v1/compliance/review/cases
```

The AWS prefix takes a region, which goes into the hostname. The Google Cloud prefix takes a project, which goes into the path, followed by the `global` location and `claudeOrganization/invoke`. Authentication differs by platform and lives in a separate adapter for each one.

*Version header.* One constant suffices. Anthropic's example calls for all three platforms send `anthropic-version: 2026-10-21`.

*Checkpoint.* Every case carries two date-time strings formatted like `"2019-12-27T18:11:19.117Z"`. `created_at` records when Anthropic sent the case. `updated_at` records the latest change: it moves when the case is sent, when it closes, and when Anthropic sends a notice about it. The job checkpoints on `updated_at` so that it catches all three events.

*Sync loop.* The job sends its stored checkpoint as `updated_at[gte]`, with `order_by` set to `updated_at` and `order` set to `asc`. That filter also returns cases slightly older than the given time so that no change is missed, and the job therefore matches results to local records by `id`. It reads every page and saves the new largest `updated_at` only after the last one.